Re-provisioning is how service comes back after a suspected MCP tunnel compromise on Claude Platform (research preview). The affected tunnel is archived, which invalidates its token and detaches its domain, and a fresh tunnel is provisioned to replace it. Alongside the new tunnel, any OAuth tokens issued by the affected MCP servers should be rotated. Logs are reviewed before the replacement goes online. Claude Enterprise uses its own recovery steps.